User experience design is the last of the six levers in the Claude Cookbook notebook "Latency Optimization on the Claude API". It addresses perceived wait time, meaning how long the delay feels to the person using a Claude-powered app while the model is working. The notebook gives two techniques: stream outputs, so that the response appears as it is generated, and show loading states.